Borderless mode, in which an MCP App's inline content runs edge-to-edge in Claude with no host padding, works well for carousels and other horizontally scrolling content that should bleed to the screen edges while moving. Apply `safeAreaInsets.left` and `safeAreaInsets.right` from `hostContext` as `scroll-padding-inline` on the scroll container. Items at rest then sit clear of the device edges, yet they can scroll underneath them. The border is controlled by `_meta.ui.prefersBorder`.